**The `requires_action` stop reason**

`requires_action` is a value of `stop_reason.type` on the `session.status_idle` event in Claude Managed Agents (beta). The session emits it when a tool call is still waiting for your answer and there is nothing else for the session to do. A custom tool call and a confirmation request are both examples of such a call. The event's `stop_reason.event_ids` field lists the calls still waiting on you. Once you resolve every blocking call, the session continues.